A technical writer wants `Ctrl+J` to stop inserting lines when she types prompts to Claude in VS Code. She knows a JSON file controls this but isn't sure what shape it should have, and her colleague already has such a file with other entries.

Claude Code reads key bindings from `~/.claude/keybindings.json` (or from the `CLAUDE_CONFIG_DIR` directory if that variable is set). For her, with no file yet, this is the complete content:

```json
{
  "bindings": [
    {
      "context": "Chat",
      "bindings": {
        "ctrl+j": null
      }
    }
  ]
}
```

Her colleague edits his existing file: he finds the entry whose `context` field is `Chat` and adds `"ctrl+j": null` to its `bindings` object. If his file has no `Chat` entry, he adds one. Both then run **Developer: Reload Window**. The Claude Code VS Code extension needs version 2.1.309 or later for this.